"Follow an existing pattern" is one of several Claude Code prompt library entries that point Claude at an example before asking for new work:

```text
look at how the existing webhook handler is implemented to understand the pattern, then build a payments webhook handler the same way
```

"Generate docs for undocumented code" asks for missing JSDoc comments on public functions in `src/auth/`, matching the style already used in the file. "Draft a document from past examples" has Claude read earlier documents in a folder to learn their structure and voice, then draft a new one.